**The `./workshop` command**

`./workshop` is the single entry point for everything in the Agent SDK Workshop (`anthropics/agent-sdk-workshop`), the hands-on materials for the Claude Agent SDK for Python. Its subcommands include `check`, `demo`, `breakout` and `reset`. Windows is the exception in how it is invoked: there the command is prefixed with `python`.

```bash
./workshop check        # standard form
python workshop check   # Windows
```